**Q: We'd like to start Claude Data with only our analytics and finance groups rather than the entire company. Can it be turned on for some people and not others?**

On an Enterprise plan, yes. Owners can limit Claude Data to specific groups by using custom roles, which would let you restrict it to analytics and finance. This group-level limit is an Enterprise plan capability.

The organization-wide Claude Data setting is in Organization settings > Artifacts (claude.ai/admin-settings/artifacts), under **Templates**, where Owners and Primary Owners manage it. Keep one date in mind as you plan the rollout: on Enterprise plans, Claude Data turns on by default on November 20, 2026, unless an owner has already saved a setting.